# Design note: array and object outputs on one Rust MCP server

The example Model Context Protocol (MCP) weather server in Rust puts both of its tools on a single struct, `Weather`. That struct derives `Clone` and has one field, `tool_router: ToolRouter<Weather>`, a type supplied by the `rmcp` crate. Its impl block carries `#[tool_router(router = tool_router)]`, and the constructor `new()` sets the field with `tool_router: Self::tool_router()`.

Inside that block, each tool is an async method under a `#[tool]` attribute that states a description and an output schema. The type argument given to `schema_for_output` determines the shape that the tool advertises for its results.

```rust
// above async fn get_alerts
#[tool(
    description = "Get weather alerts for a US state.",
    output_schema = schema_for_output::<Vec<Alert>>()
)]

// above async fn get_forecast
#[tool(
    description = "Get weather forecast for a location.",
    output_schema = schema_for_output::<Forecast>()
)]
```

**The array case.** `get_alerts` returns a list of `Alert` structs, each with the strings `event`, `area`, `severity`, `description` and `instructions`. Naming `Vec<Alert>` as the schema type means that `structuredContent`, the JSON part of the tool result, is itself an array. No enclosing object holds the list.

**The object case.** A forecast includes values besides its list. `Forecast` has `latitude`, `longitude` and `periods: Vec<Period>`, with the nearest period first, so `get_forecast` returns an object.

**Version condition.** A top-level array in `structuredContent` is first allowed by MCP revision 2026-07-28. Revisions before it don't allow that shape, so the `Vec<Alert>` declaration depends on this revision.